**`MessageStream` and `isinstance` checks**

`MessageStream` and `AsyncMessageStream` are the objects that `client.messages.stream()` yields in the Anthropic Python SDK. They stopped inheriting from `Stream` / `AsyncStream` many releases ago, though a compatibility shim let `isinstance(stream, anthropic.Stream)` keep passing with a `DeprecationWarning`. Version 1 removed the shim, and that check now gives `False`. Test against the concrete class, and reserve `Stream` for a raw `create(stream=True)` stream.

```python
from anthropic.lib.streaming import MessageStream

if isinstance(obj, MessageStream):
    ...
```